A developer who needs audio, video, recording or share settings in a Zoom Windows Meeting SDK app calls one of four methods. Audio settings come from `GetAudioSettings()`, video settings from `GetVideoSettings()`, recording settings from `GetRecordingSettings()`, and share settings from `GetShareSettings()`. All four sit on the same root service, `ISettingService`. These paths appear under "Settings & Pre-Meeting" in the singleton hierarchy guide of the Zoom plugin, a partner-built Claude plugin kept in Anthropic's knowledge-work-plugins repository on GitHub.

```
ISettingService → GetShareSettings()
ISettingService → GetRecordingSettings()
ISettingService → GetVideoSettings()
ISettingService → GetAudioSettings()
```